A member of a Claude Enterprise organization who resolves both a daily and a monthly spend limit appears twice in the effective spend limit report, once for each period. Rows are keyed by member and period together, and a pair gets a row when the member resolves a limit for it. These rows are `BetaSpendSummary` objects in the `data` array of the Claude API's beta List Effective Spend Limits endpoint (`GET /v1/organizations/spend_limits/effective`, Claude Enterprise only), and each carries `spend_limit_id`, `source`, `scope`, `period_to_date_spend`, `period`, `currency`, `auto_raise`, `amount` and `actor`.